Putting a rate-limit override on a Claude API workspace, or removing one, is done for one rate-limit group at a time. The request is a `POST` whose path carries both a workspace ID and a rate limit ID:

```
POST /v1/organizations/workspaces/{workspace_id}/rate_limits/{rate_limit_id}
```

In the beta organization endpoints of the Claude API, the name of this call is Set Workspace Rate Limits.